**Recognizing an `fdrl_` ID**

An ID such as `fdrl_01SDCCSbTxrXDpWc1phhtcfK`, with its `fdrl_` prefix, is the `id` of a federation rule in the Claude API. The object carrying it has `"type": "federation_rule"`, along with `name`, `description` and `attributes`, the issuer fields `issuer_id` and `issuer_name`, the nested `match` and `target` objects, `oauth_scope` and `token_lifetime_seconds`. That is the shape shown in the example response of List Federation Rules, the beta endpoint at `GET /v1/organizations/federation_rules`.